A `SDKERR_WRONG_USAGE` result when starting raw capture in a Zoom meeting may point to missing permissions, since the app needs to be host or co-host or to hold special SDK app privileges. No file appears on disk after a successful start either, because only callback-based raw data capture is switched on. The Windows guide in the Zoom plugin for Claude marks the responsible Meeting SDK call, `StartRawRecording()`, as critical to make before capturing video by raw recording.

```cpp
SDKError err = recordingCtrl->StartRawRecording();
if (err != SDKERR_SUCCESS) {
    std::cerr << "[VIDEO] StartRawRecording failed: " << err << std::endl;
    return;
}
```